Novasol, as a plugin for Claude, covers self-catering holiday rental search only. Its Claude marketplace listing states that it does not cover hotels, flights, car hire, package holidays, city apartments for short-term urban stays or aggregate price statistics. It also performs no booking or payment action.